A program manager at a nonprofit runs a dozen projects in Hive. She sets budgets and owners, logs time spent and arranges dashboards. Before adding an integration to Claude, she wants to see the exact operations it offers for that kind of work.

The Hive plugin's listing in the Claude marketplace has a Tools section that names them. For accounts, it lists `accountActivityFeed` and `accountManagementStatus`. For projects, it lists `addProjectBudget`, `addProjectOwner` and `addStatusToProjectView`.

Several other listed tools bear on her routine as well: `addActionActualTime`, `addDashboardTab`, `addFilesToFileLibrary`, `activateSequenceVersion` and `aggregateRecords`.

She can compare these names with her regular chores, matching budget setup to `addProjectBudget` and owner assignment to `addProjectOwner`. According to the listing, the plugin respects her existing workspace permissions and authenticates through her Hive account.